**HIPAA readiness and adaptive thinking**

HIPAA readiness is one of two data-handling categories in which adaptive thinking has the status eligible on Claude Platform. The other is zero data retention, which has restrictions for Covered Models. Both statuses apply to a single endpoint, `/v1/messages`. Adaptive thinking means that Claude evaluates every request afresh and determines whether to think before answering and for how long.